**Stopping a custom-spawned Claude Code process after an abort**

Making an aborted query end its process is the spawn function's job when a TypeScript Agent SDK app uses the `spawnClaudeCodeProcess` option. With Node's `spawn()`, that means handing over the abort signal the SDK provides. A process hosted in a VM or container calls for one more step: remove the VM or container on either of two events, the signal firing or the process exiting. The signal in question is the `signal` field of `SpawnOptions`.

```typescript
const child = spawn(command, args, { cwd, env, signal });
// tearDown is the app's own VM or container cleanup
signal.addEventListener("abort", tearDown);
child.once("exit", tearDown);
```